**Q: I keep seeing people mention "mods" for Claude Code. What are they, technically, and when does their code actually run?**

A mod is a small function written in TypeScript that hooks into an action Claude Code performs. Anthropic gives three examples of such actions: calling a tool, asking for permission, and drawing part of the screen. Relative to the hooked action, a mod has three possible timings. It can run before the action, it can run after the action, or it can run instead of the action, taking the place of what Claude Code would have done. These hooks are the means by which mods change Claude Code's behavior.